**KEEP_ALIVE_REQ and KEEP_ALIVE_RESP in Zoom RTMS**

`KEEP_ALIVE_REQ` (`msg_type` 12) is the heartbeat ping that the Zoom RTMS server sends, and `KEEP_ALIVE_RESP` (`msg_type` 13) is the pong that the client returns. The pair keeps the same numbers on both RTMS connections, the signaling WebSocket and the media WebSocket. In the manual WebSocket example of the partner-built Zoom plugin (anthropics/knowledge-work-plugins), the signaling handler answers by echoing the ping's timestamp:

```javascript
case 12:  // KEEP_ALIVE_REQ
  const signalingWs = signalingConnections.get(streamId);
  if (signalingWs) {
    signalingWs.send(JSON.stringify({
      msg_type: 13,               // KEEP_ALIVE_RESP
      timestamp: msg.timestamp
    }));
  }
  break;
```